**The same reference passage in request after request**

An onboarding bot built on the Claude API includes one long handbook passage in every call. Repeated input of this kind is where cost and latency can be reduced: the passage is cached and later requests reuse it. When the passage is delivered as a `search_result` block (citable text with a source and title), the mechanism is prompt caching, activated by adding `"cache_control": {"type": "ephemeral"}` to that block. Caching requirements such as minimum cacheable lengths still have to be met.